A film-subtitling team has drafted a four-ticket rollout: change the Claude model on day one, restore its settings on day two, ship the rewritten instructions on day three, and swap the second model that the agent consults on day four. Their lead collapses the tickets into one.

A model migration in Claude Managed Agents (beta) belongs in a single agent update. That update sends `model` as an object holding the new model's ID and every chosen setting, such as `effort`, `speed` or `inference_geo`. Prompt changes go in the same update, and so do changes to the advisor, the second model.

Splitting the work has real costs. An update to a new model replaces the whole `model` value and resets each setting that it leaves out. And if the agent's new model and the current advisor aren't a valid pair after the update, the API returns a 400 error.